**Testing resources with the MCP Inspector**

The MCP Inspector is a tool with a web interface that can be used to test resources, the read-only data endpoints of a Model Context Protocol (MCP) server. For a Python server defined in `mcp_server.py`, testing takes two steps. First, start the server with this command:

```
uv run mcp dev mcp_server.py
```

Then navigate to the web interface, where the server's resources can be tried out.